The last step of the payroll-prep skill in Anthropic's small-business plugin, "Sync to the books," comes after the owner submits the run. Claude posts a journal entry to the ledger for gross wages, employer taxes and any labor allocated to jobs, confirming that amounts match what actually ran, not what was proposed. If the connected ledger's connector has no journal-write path, Claude says so in one line and hands the balanced entry to the owner or bookkeeper to key in.